Snapshot tests for a gym's workout card generator expect responses made up of text blocks only. They passed on Claude Opus 4.8. After the model was changed to Claude Opus 5, responses began to include `anthropic.ThinkingBlock` items, although the Go request still leaves `Thinking` unset.

An unset field means different things on these models. On Opus 4.7 and Opus 4.8 it meant no thinking. On Claude Opus 5, thinking is on by default, and the same request runs adaptive thinking, where Claude decides when and how much to reason.

The team can update its tests to allow thinking blocks ahead of the final `anthropic.TextBlock`, or turn thinking off explicitly in the Anthropic Go SDK:

```go
Thinking: anthropic.ThinkingConfigParamUnion{OfDisabled: &anthropic.ThinkingConfigDisabledParam{}},
```

Claude Opus 5 accepts that at effort `high` or lower, and returns a 400 when it is paired with `xhigh` or `max`.